**Q: Claude Code cloud session, Anthropic-hosted environment, three repos. Which repo's settings win?**

No repository's full settings file applies. In an Anthropic-hosted environment, a Claude Code cloud session with several repositories starts above the clones. From each repository's `.claude/settings.json`, the shared project settings file, it reads just two keys: `enabledPlugins` and `extraKnownMarketplaces`. Permission rules, hooks, `env` and every other key in those files go unread. One caveat concerns the second key: although the session reads `extraKnownMarketplaces`, the plugin marketplaces that a repository declares still aren't added in a cloud session. This answer is specific to Anthropic-hosted environments, so don't assume the same handling in a self-hosted environment, which has its own rule for which repository's settings apply.